At a regional newspaper, Marcus has finished the internal service that returns each journalist's Claude Desktop settings. The newsroom laptops are already enrolled in MDM (mobile device management), and he needs them to start asking his service for configuration without visiting any desks.

His service is a bootstrap server, and the devices find it through the bootstrap keys. With MDM, he deploys a profile that sets `bootstrapUrl` to the server's HTTPS address. If the newspaper uses a separate identity provider, the same profile also sets `bootstrapOidc`. At launch, Claude Desktop then authenticates and requests the user's configuration from that URL. The profile serves as the trust anchor, while the settings that the server is permitted to set come from its JSON response.